`runs` and `end-run` work as a pair for dynamic workflows (beta) in self-hosted Claude Managed Agents. `runs` lists open workflow runs with their session IDs and run IDs. `end-run <session-id> <run-id>` ends one, and `end-run <session-id> --all` ends all of a session's runs. An ended run can't be resumed. On Kubernetes, with the earlier object names substituted if `earlierNames: true` is set:

```bash
kubectl -n cma-server exec deployment/cma-server -- /usr/local/bin/cma-server sched -config /etc/cma-server/config.yaml runs
kubectl -n cma-server exec deployment/cma-server -- /usr/local/bin/cma-server sched -config /etc/cma-server/config.yaml end-run <session-id> <run-id>
```